### Am I allowed to put the Claude logo on my login page?

*Hobby developer here, a bit nervous about using another company's name and logo. What tells me what's okay for the sign-in button?*

Read the Linked Identity Terms at https://www.anthropic.com/legal/linked-identity-terms. They set out how you may use the Claude name and logo on the Claude sign-in button, the Claude Platform OAuth button with phrases such as "Sign in with Claude" or "Continue with Claude".

If you later add the Linked billing button, which reads "Link your Claude organization", a different document applies to it: the Linked Billing Beta Terms at https://www.anthropic.com/legal/linked-billing-terms.

Keep in mind that Claude Platform OAuth is a Beta Service. It is prerelease software whose endpoints, parameters and behavior can change during the beta, and it might not be suitable for production use.